An admin at a pottery-class marketplace left a terminal open overnight with an `org:admin` access token exported. Next morning his Admin API calls return 401. He tries activating a different `ant` profile, and nothing changes.

Switching profiles can't help in that shell. With `ANTHROPIC_AUTH_TOKEN` exported and `ANTHROPIC_API_KEY` unset, the SDK and the `ant` CLI send the exported token on every call, whichever profile is active. That token is short-lived, and nothing renews it in the variable.

The first step is to run the export again, which gets a new token if the old one has expired:

```bash
export ANTHROPIC_AUTH_TOKEN=$(ant auth print-credentials \
  --profile admin --access-token)
```

Should the 401 responses continue, he signs in again with the same `ant auth login` command he originally used, such as `ant auth login --profile admin --admin`, and then reruns the export.